**Q: Which key controls whether users can have Developer Mode in Claude Desktop? We don't use MDM.**

The key is `developerModeEnabled`, a boolean described as "Allow Developer Mode". Claude Desktop v2.37337.1 (2026-10-13) added it to managed configuration.

Without MDM, you set it through the JSON form used for local-file or bootstrap remote configuration, where it sits under `workspace`. This example disallows Developer Mode:

```json
{
  "workspace": {
    "developerModeEnabled": false
  }
}
```

Use `true` to allow it. Organizations that deploy through a plist or the Windows registry use the MDM key name `developerModeEnabled` directly. Since v2.37337.1 is the release in which the key first shipped, confirm that your devices run that version or a later one.